**Q: A teammate says Claude Fable 5.2 must sit in a slower class than Claude Opus 5.6 because it costs more. Is that true?**

Not according to the comparative latency ratings, where both models are rated Moderate. Across the current lineup the ratings are:

- Claude Fable 5.2: Moderate
- Claude Opus 5.6: Moderate
- Claude Sonnet 5.6: Fast
- Claude Haiku 5.5: Fastest

These labels compare the four models with one another and are not response times. The latency that you actually see depends on three things: the length of the prompt, the length of the output, and the thinking effort. If Fable 5.2 and Opus 5.6 feel different in your application, check whether those three factors are the same in both tests.